Which `using` directive brings the Claude Files API types into a C# file? In the Anthropic C# SDK, the methods and the types are found in two places. The methods, such as `Upload` and `Download`, hang off `client.Files` on an `AnthropicClient` (SDK 12.41.0 or later, with no beta header). The types that describe an upload and its result, including `FileUploadParams` and `FileMetadata`, come from importing `Anthropic.Models.Files`.

```csharp
using Anthropic;
using Anthropic.Models.Files;
```